An infrastructure engineer named Mei wants a Claude Code cloud session to run a locally installed tool on her MacBook. Her home directory also holds deployment scripts that she doesn't want Claude to run, and she knows a connected session can reach files beyond the folder she picks.

Mei sets limits on the computer itself. She adds deny rules, which block actions she specifies, to `~/.claude/settings.json` on the MacBook. Because she's on macOS, she also turns on the sandbox for shell commands, a step that applies on Linux as well.

Her teammate with a Windows machine can add deny rules in the same way, but he has no second layer: on Windows, commands from the connected cloud session run without a sandbox.